An application that sends text together with images, needs up to 1M tokens of context, and wants a text answer of up to 128K tokens from the synchronous Messages API fits within the limits of Claude Sonnet 5.5. For judging how recent this model's knowledge is, one date covers two measures: June 2026 is both its training data cutoff and its reliable knowledge cutoff (the point through which its knowledge is most extensive and reliable).